On Tuesday, a museum curator asked Claude Cowork to look up exhibition dates, and Claude said her usual browser wasn't available and carried on. On Wednesday she wrote "use Claude in Chrome for this," and Claude stopped to ask her a question first. She wondered why it behaved differently.

Cowork has two browsers: the built-in browser in the Claude Desktop app, and Claude in Chrome, an extension in her own Chrome browser. The fallback depends on how the browser was chosen. If the preferred browser, set under **Settings > Cowork** in Claude Desktop, isn't available, Claude tells her and continues with the other one. If she asks for a specific browser by name and it isn't available, Claude tells her and asks before using the other one. Naming the browser in the request gives her a say before any switch.